**I set server-side fallback to `"default"` so that I wouldn't have to pick models myself. Some refusals still come through. Shouldn't the default always have somewhere to go?**

It doesn't always. Server-side fallback on the Claude API retries a declined request on another model, and the `"default"` setting routes to a recommended model. For some refusal categories, no model is recommended. Default routing then has no destination for the request, and you get the refusal back as a 200 response with `stop_reason` set to `refusal`.

Look at `stop_details.category` to learn which category you hit. If that category allows a retry, send the request to another model from your own code. Logging the category for each refusal shows which prompts end up in this situation.